Matching the name alone won't satisfy the rule that a request holding running or late tool results needs a wait tool entry. Under async tools on the Claude Messages API (Claude Opus 4.8 and newer models), a tool that you defined yourself under the same name isn't recognized for that role, and it can't share `tools` with the real one. Rename yours, for example to `pause_job`, and add the entry whose type is `wait_20261101` and whose name is `wait`:

```json
{ "type": "wait_20261101", "name": "wait", "max_wait_seconds": 600 }
```